A Claude Tag rate limit shows up in the Slack thread as a reply from Claude saying it hit the session rate limit or is rate limited delivering a message. The reply names a short wait, usually a few seconds. The requester should wait that long and re-send the message. A rate-limited request spends nothing, and raising the organization's spend limit doesn't clear it. An organization that hits this often should contact its account team.